# Why the self-hosted push prompt never names the branch

Branch names are untrusted text, so the prompt about unpushed commits in a Claude Code self-hosted session (Team and Enterprise public beta) carries only a count. On a detached HEAD, Claude is told to make a branch first:

```sh
printf '{"decision":"block","reason":"There are %s unpushed commit(s) on a detached HEAD. Please create a branch and push it to the remote repository."}' "$unpushed"
```

On a branch, the reason instead refers to "the branch checked out in the project directory" and asks for a push to the remote. Both messages come from the reference Stop hook, `stop-hook-nudge.sh`.